Claude Tag can use a Slack channel's shared connector and a member's personal connector, linked to her own Claude account, within one request. In Anthropic's illustrative example, Priya asks in #checkout-migration: "@Claude check my Google Drive doc 'Checkout migration, Q3' against what we've shipped. What's still open?" Claude reads the merged pull requests through the channel's GitHub connector. It reads the doc, which only Priya can open, through her Google Drive connector, separately from the channel's work, and then posts what shipped and what's left.